**When I compare our production export with the ERP I get a pile of mismatches. What would Claude for Manufacturing look at first?**

It would look at the dates each source covers. The plugin's shared guidance, `absent-is-not-zero.md`, says windows that do not overlap cannot be joined, and it tells skills to check window overlap before anything else because that explains most large mismatch counts. A window here is the span of time an export or pull includes. The example given is a production export covering 1–31 August set against an ERP pull covering 1 August–3 September. Joining those two "will manufacture mismatches out of nothing," since records from the first three days of September fall outside the production export.